**Choosing how to hand `ant` a body on stdin**

Anthropic's `ant` CLI accepts a whole Claude API request body, in JSON or YAML, on standard input. The body has to be available the moment `ant` starts. Pick the mechanism by where the content comes from.

**The body is written inline in the script.** Use a heredoc and quote its delimiter, as in `<<'YAML'`, so that the shell expands nothing inside it.

**The body is saved on disk.** Redirect it with `< file`.

**The body is in a variable, and the shell is bash or zsh.** Use a here-string, `<<<"$body"`.

**Another program produces the body.** Store the output, then pass it along: `body=$(python3 gen.py) && ant ... <<<"$body"`. Chaining with `&&` skips the API call when the generator fails.

**A required field holds a secret.** A here-string can write its content to a temp file. For a case such as `auth` on the beta vault credentials command, pipe from `printf`:

```sh
printf '%s' "$body" | ant beta:vaults:credentials create ...
```

Should `ant` miss this body, it stops and sends nothing.

**Some strings come from people or systems you don't control.** Whichever mechanism you choose, escape a leading `@`, written `\\@` in JSON. `ant` reads a string that begins with `@` as an `@file` reference, meaning it substitutes the contents of the named local file and sends them.